**Why a full diff against a Managed Agents agent can report false changes**

A deployment script reads a Claude Managed Agents agent, compares the whole object with the definition it originally submitted, and finds differences although nobody edited anything. The read may simply include fields and default values that the script never sent. Strict equality is therefore the wrong test for whether an update is needed. Take each field that the script itself sets, compare that field with the read, and ignore the rest.